**Header (shared secret)** connectors in Claude for Government were affected by a change in release 2026.12.02.1. The release changed the **Connectors** card to ask for the headers again whenever an administrator changes the server URL of a connector that uses **Header (shared secret)**. An administrator who edits such a connector's URL should have the headers ready to enter.